**Q: Poptin plugin for Claude: what's in it, and what host does it connect to?**

The Pop Ups & Forms - Poptin plugin in the Claude marketplace includes one connector and two skills. The connector is named Poptin Popups and Forms, and it connects to `mcp.popt.in`. The two skills are `analyze-poptin-popups-and-forms` and `manage-poptin-popups`. They split the work between reviewing and changing. The first reviews the performance and rankings of Poptin popups and embedded forms using the connected Poptin account. The second inspects and manages existing popups and embedded forms, with actions that include rename, pause, resume, domain changes and deletion.